**Can Claude see the limit, or only hit it?**

The backend of a genealogy research agent kills any job that runs too long. Its developer is puzzled that Claude never hurries to summarize before the cutoff.

Claude cannot see that cutoff. Limits on a Claude API task come in two kinds. A **stop** is enforced from outside the model, by the application's code or by the API, and the model has no view of it. A **signal** is a count the model can see and pace itself to, and nothing enforces it.

The backend's timeout is a stop, as are `max_tokens` and a cap on calls. A task budget, a last-call message and the elapsed time shown to the model are signals. To let Claude pace itself, the developer adds a signal, here the elapsed time, and keeps the timeout, since a signal holds nothing back by itself.